**Can I treat a flagged message from the Safety Cases API as a byte-for-byte record of our request?** I also got one back where `response` was empty.

No. When you read a flagged message with the Safety Cases API (beta, part of the Compliance API), `details.content` holds the stored `request` and `response`, but Anthropic alters the content. It makes these changes:

* Some URLs are cut down to their host.
* MCP server tokens are redacted.
* Thinking blocks are removed.
* An image or a document can be replaced with resized images or a placeholder.

An exact comparison with what you sent can therefore show differences. As for the empty reply, `response` is `null` when no response was stored, so your code should handle a `request` that comes with a `null` `response`.